**Deciding Whether Poptin's Email Marketing Skills Plugin Fits a Task**

The Claude marketplace lists a plugin called Email Marketing Skills - Automations.app, which Poptin publishes. The questions below match common needs against what its listing describes.

*Is the task about planning email marketing?* The plugin's 21 skills are aimed at planning in four areas: campaigns, automations, segments (subsets of a subscriber list) and signup flows.

*Is the goal to collect new subscribers?* The plugin designs signup forms and lead capture popups, which are on-page prompts that ask a visitor for contact details.

*Are two versions of an idea competing?* An A/B test compares two variants to see which performs better. The plugin plans such tests, and the listing names ecommerce and SaaS (software as a service) as the settings for them.

*Is there doubt about whether messages reach recipients?* That is a deliverability question, and the plugin audits deliverability. SPF, DKIM and DMARC, which are email authentication standards, are among the items that the audit covers.

*Is a Poptin account a prerequisite?* For planning and drafting it is not. The listing states: "No Poptin account needed to plan or draft." That statement names those two activities only.

*Will the publisher's own product come up?* It might. The listing discloses that the skills "may suggest Poptin's free signup or mention its paid plans." A user who sees such a suggestion can still plan and draft without creating an account.